**How the ap-processor skill decides where a bill belongs**

Anthropic's small-business plugin, published in the GitHub repository anthropics/knowledge-work-plugins, contains a skill named ap-processor. One of its reference files, coding_rules.md, covers bill coding, which means assigning each vendor bill to the right account, class and job.

The rules rank five kinds of evidence, strongest first. The vendor's history in this ledger leads: if the last eight bills from a supplier went to Materials and Supplies, the ninth almost certainly does too. Second is the purchase order (PO), since a PO written against a job carries the job code with it. Third is the line detail, where "Compressor, 3-ton" reads differently from "shop towels." Fourth is a rule the owner has stated, such as sending anything from the uniform service to Overhead, which holds until the owner changes it. When none of these applies, Claude is told to ask.

Claude is instructed to take the strongest available signal and stop there. The file gives the reason in one sentence: "Stacking weak signals produces confident nonsense."

A separate confidence threshold decides which bills need the owner. Claude codes a bill automatically when vendor history agrees across at least three prior bills and nothing on the current bill contradicts it. Every other bill goes on a "needs your call" list, each with a proposed code and one line of reasoning. That list is meant to stay short and specific, on the reasoning that an owner will answer four questions and will ignore forty.